**File and chat reply compared: portfolio-rebalance-review**

A run of the portfolio-rebalance-review skill in Anthropic's Claude for Financial Advisors plugin yields a markdown file and a closing chat message. The skill's Output step (Step 6) treats the two differently.

| | Markdown file | Chat close |
|---|---|---|
| Order | Everything is written here first | Follows the file |
| Structure | Opens with the drift analysis, keeping the section headings and line labels of `templates/drift-analysis.md`, which Claude reads before writing | Summary, then two to four directions to go deeper |
| Opening text | Executive Summary | The same Executive Summary sentences, not a paraphrase |
| Tables | Kept here | Left out |
| First person | Claude never appears as "I", "me" or "my" | Not covered by the rule, since it is a message and not part of the file |

The shared opening is what the skill calls its Summary-First Convention. The chat reply ends on a closing pair, the directions and a question about exporting to other formats, with nothing between them.

The voice rule asks for the advisor's voice or none at all. It applies to the drift analysis and to the rebalance rationale memo, which is a books-and-records item that other people read without the conversation around it.

Because both outputs start with identical sentences, the limits on the Executive Summary hold in each. When the run produced a draft rebalance plan, the summary says that the plan follows and names the sleeves (portions of the allocation, such as Fixed Income) it addresses. It says nothing about how well the changes would work or what they would cost. If the advisor shares any of it with a client, the skill says to run that material through /compliance first.